**Where MCP prompts are most valuable**

Prompts, the pre-written instruction templates of the Model Context Protocol (MCP), are particularly valuable when a server has a specific focus area. Document management, data analysis and code generation are examples of such areas. A focused MCP server can provide its users with well-tested prompts that make effective use of the server's tools.